**A research session stops looking things up**

Yusuf, a market analyst, has Claude Code compile a comparison of several hundred suppliers. Late in the session, the answer notes that Claude continued with the information it had already gathered instead of searching further.

The session hit the Claude Code limit on calls to WebSearch, the tool Claude uses to search the web. The default cap is 200. Once Claude reaches it, further WebSearch calls return a notice telling Claude to continue with what it has gathered and to say so in its answer. `CLAUDE_CODE_MAX_WEB_SEARCHES_PER_SESSION` changes the cap:

```bash
export CLAUDE_CODE_MAX_WEB_SEARCHES_PER_SESSION="600"
claude
```

Any positive whole number works, with no upper bound. Other values are ignored and the default applies, so Yusuf can raise the cap but can't turn it off. The variable requires Claude Code v2.1.212 or later.